A junior counsel has two hours to check forty citations in a draft before her supervisor reads it. She needs to know which ones deserve her time first.

The `litigation-legal` plugin in Anthropic's claude-for-legal repository tiers its citations so that verification time goes where it matters. A citation retrieved through one of its legal research connectors (CourtListener, Trellis, Everlaw or Aurora) is tagged with its source and can be traced back. A citation that came from the model's knowledge or from web search carries one of two tags instead:

```
[verify]
[verify-pinpoint]
```

Anything bearing either tag should be checked against a primary source before anyone relies on it, so those are the cites she starts with. The source-tagged ones give her a trail to follow. The whole document remains a draft for attorney review, not a legal conclusion.